**`support_routes` in the Claude Cookbook routing example**

`support_routes` is the Python dictionary that defines the available paths in the routing example of the Claude Cookbook recipe "Basic workflows" (December 19, 2024). It has four lowercase keys, "billing", "technical", "account" and "product", and each value is a specialized prompt string. The recipe's own function, `route(input: str, routes: dict[str, str]) -> str`, picks a key for a ticket and answers with the matching prompt. The sample, which is not production code, calls it once per ticket in a loop (extra print lines omitted):

```python
for i, ticket in enumerate(tickets, 1):
    print(f"\nTicket {i}:")
    response = route(ticket, support_routes)
    print(response)
```